**Can I treat `messages` as append-only when stopping an async call?**

*My history store never edits old entries. With async tools on the Claude Messages API, will that work for the `failed` result that ends a call early?*

It works only when a response from Claude follows the call's last result. In that case you add the `failed` result as a new `tool_result` block.

When no Claude response follows the call's last result in `messages`, replace that result instead of adding a second one, so your store needs to allow that edit. Look at what you're overwriting, too. If it's a progress update (a later `running` result carrying output, such as `120 of 228 tests done so far`), copy its output into the `failed` result's `content`. Otherwise that output is lost.